**Q: The payments team already set up claude-tag-oncall in our Slack workspace. My understanding is that my team can run setup too without wiping out theirs. Is that right?**

Yes. The setup skill, `oncall-init`, is meant to be run once in each team's monitoring channel, which is the standing channel where that team's alerts land. Each run appends that team's part to the one oncall memory that every channel reuses, and it never overwrites another team's part. During your run, Claude guides you through the process, checks which tools it can reach, learns how your team's oncall works, and then adds your team's section alongside what the payments team saved earlier.